**Unified Claude and instructions in attached text files**

Unified Claude, the single **Claude** tab for chats and tasks in Claude Desktop on third-party platforms (3P), treats attached text files with some caution in version 20.10192.0 or later. When a user attaches a text file that contains instructions but doesn't say what to do with it, Claude usually asks the user before following those instructions. A user who wants them carried out right away says so in the message.